**Why a budgeted session can fail at creation**

Putting a spend cap on a Claude Managed Agents session comes with a condition on models: each one that the session is able to run must have a public list price. When even one of them lacks such a price, the `sessions.create` call carrying the `budget` field does not succeed. In the beta Managed Agents API, that failure is identified as `model_not_budgetable`.